To notice that an eval harness for a Claude app has changed, the runner needs an approved fingerprint of it. In the claude-api skill's `runner-scaffold.mjs`, that fingerprint is a sha covering the runner script, `_state.json.harness_paths`, and lockfiles found in either of two places: next to the script, or in the directory the command is launched from. The user creates the record by running the scaffold once with the `--approve-harness` flag.